Hiro develops a research assistant for a museum, and the collection archive is far larger than what he wants to hand the model for each question. He exposes the archive through resources on a Model Context Protocol (MCP) server, meaning read-only data sources that supply context. This suits his problem because the AI application accesses resource data directly and decides how to use it.

His application has several options after reading a resource. It can select only the relevant portions, search the data with embeddings or keyword search, or pass the raw data directly to the model. Hiro uses embedding search over the large archive and sends a short exhibit schedule through unchanged. Both choices are made in his application, since resources are controlled by the application, unlike tools, which the model decides to call.